**Q: We expect dozens of concurrent push subscriptions with MCP Events. Do they share one stream? Anything to watch at the transport level?**

They do not share a stream. The non-normative SDK guidance in SEP-3415 (MCP Events extension, created 2026-10-05) has the client SDK open one `events/stream`, a long-lived request that delivers events as notifications, for each subscription. Incoming notifications are routed to the right subscription by `_meta["io.modelcontextprotocol/subscriptionId"]`. Adding a subscription opens a new stream, and removing a subscription cancels the stream that belongs to it.

The thing to watch is the HTTP version. On HTTP/1.1 every stream is its own TCP connection, so dozens of subscriptions mean dozens of connections. For that reason the guidance says SDKs SHOULD prefer HTTP/2 when many subscriptions are active.